Suppose a tool in your MCP test server changes a value, and the following read from the MCP Inspector shows no trace of the change. On a modern (2026-07-28) connection, this is what happens if the write went to a server instance that was discarded after the request, so the read was served by a different one. The cause is a stateless handler constructed per request, which has no way to keep state from one call to the next.